Anything that appears only in the second or later frames of an animation never reaches the model when the file goes to the Claude API as an image. If the important moment of a screen capture comes at the end of the loop, the model will not see it. The reason is the API's handling of animated GIFs: only the first frame is used. Anthropic once substituted a PNG of that frame for a GIF in a caching test, and the input token count was identical.